**Budget removal as the exit from unmeasurable spend**

Removing the budget is how you resume a Claude Managed Agents (beta) session whose usage has come to include a model with no list price. In that state the budget cannot measure spend anymore, the session can pause with a `stop_reason` of `budget_reached`, and attempts to change the budget are rejected. In Python:

```python
unbudgeted_session = client.beta.sessions.update(session.id, budget=None)
```

Removal is one-way for a session, so it cannot be capped again afterward.